**Q: I used to connect to a Claude Code Remote Control session from another client and point it at a different project folder. Now it won't budge. Is that a bug?**

It is intended behavior. Claude Code 2.1.321, dated November 9, 2026, changed Remote Control sessions so that they keep the folder they were started in. From that version on, a connected client can no longer move a session to another folder, so the workflow you remember is gone. The folder is settled when the session starts, which means work in a different project needs a Remote Control session started in that project's folder.